# Troubleshooting: a 400 error after adding the Claude API wait tool

**Symptom.** A Claude API request that used to succeed returns a 400 error once the wait tool, `wait_20261101`, joins the `tools` array. The wait tool is an Anthropic-defined client tool that belongs to async tools.

**Likely cause.** Many applications stamp the same optional properties onto every tool they send. Entries in `tools`, user-defined ones included, can carry properties that govern loading, permitted callers and input validation: `cache_control`, `strict`, `defer_loading`, `allowed_callers`, `input_examples` and `eager_input_streaming`. Support for each one depends on the type of tool, and the wait tool supports only one of the six.

**Diagnosis.** Print the wait tool's definition exactly as it leaves your application and compare it with this list.

| Property on `wait_20261101` | Result |
| --- | --- |
| `cache_control` | Accepted |
| `strict` | 400 error |
| `defer_loading` | 400 error |
| `allowed_callers` | 400 error |
| `input_examples` | 400 error |
| `eager_input_streaming` | 400 error |

**Fix.** Remove the five rejected properties from the wait tool and exempt it from whatever code applies the defaults. If you want a prompt-cache breakpoint at that definition, this property can stay:

```json
"cache_control": { "type": "ephemeral" }
```

**Related check.** `cache_control` marks a prompt-cache breakpoint at the tool definition that holds it, and every tool type supports it. Placement matters for the two client toolsets, in which one entry declares a fixed group of member tools. With `computer_toolset_20260801` or `browser_toolset_20260801`, write it on the toolset entry, because the per-member values inside `configs` are not a valid location. A tool that sets `defer_loading: true` cannot hold `cache_control` at all.